**Three different Claude models share one workspace here. After EFS takes effect, which of them does it cover?**

All three. On Claude Platform, Enterprise Frontier Safeguards (EFS) is the beta Zero Data Retention offering for eligible organizations, and it applies at the level of the whole workspace. From the moment it takes effect there, every request to every model in that workspace falls under it, and that includes models with no data retention requirement.

The limit on coverage has to do with the kind of data, not the model. EFS covers Messages API requests, but it does not cover data that Claude Platform features store for their own use, even within such a request. Code execution containers, Files API uploads, Batch API results and Claude Managed Agents sessions are examples.